**Picking a backup model for a Claude Opus 5.5 agent. Would Claude Opus 5 or Claude Sonnet 5.5 see what it has already thought through?**

Neither would. Apart from Claude Opus 5.5 itself, the only models that read its `thinking` blocks are Claude Fable 5.1, Claude Mythos 5.1, Claude Fable 5.2, Claude Mythos 5.2, Claude Opus 5.6 and Claude Sonnet 5.6. Route the conversation to one of those and the reasoning is kept, with `input_transformations` returned as `[]`. Route it to any other model, including your two candidates, and the Claude API drops the Claude Opus 5.5 blocks for that request with the reason `model_binding_mismatch`. You get a 200 rather than an error, so the backup answers, just without the earlier reasoning.